Claude told Sofia that it had started a build and handed some research to helpers, and the chat has been quiet since. She suspects that one shell command is stuck and wants to look at it without hunting through system processes.

The **Background tasks** pane in the Code tab of Claude Desktop is the place to look. It shows the background work running inside the current session: subagents, background shell commands, and dynamic workflows. Sofia can open the pane once the session has background work, which hers now does.

Clicking any entry lets her see its output in the subagent pane or stop it, so she can read what the build printed and end it if needed. The pane covers only the current session. For other sessions, she uses the sidebar or asks Claude to check on them.